`ant auth logout` deletes the tokens of the active profile in the Anthropic CLI (`ant`); with `--all` it deletes every profile. From `ant` 2.9.0 it revokes the tokens as well, at the profile's saved `base_url` or, failing that, at `ANTHROPIC_BASE_URL`. A proxy or gateway named in that variable would get the tokens, so remove it for the call. PowerShell lacks `env`; use its form in a new window, because it clears the variable there.

```sh
env -u ANTHROPIC_BASE_URL ant auth logout
```

```powershell
$env:ANTHROPIC_BASE_URL = $null; ant auth logout
```